**"Allowed by PermissionRequest hook" in a Claude Code transcript**

Seeing "Allowed by PermissionRequest hook" in place of the plan approval dialog means a hook answered the request. Plan mode has ended, the permission mode from before plan mode is back in effect, and work continues in the same conversation. Clearing context to begin a fresh implementation session is something the dialog offers and the hook route cannot do. The cause of this behavior is a `PermissionRequest` hook returning an approval for the `ExitPlanMode` tool, which Claude uses to ask to proceed with a plan.